The On-Call Kit from Anthropic (anthropics/oncall-kit) rules out vendor coupling and unreviewed memory. A skill (a markdown instruction file for Claude) that names a specific tool is considered a bug, because the binding belongs in `STACK.md`. Channel memory, the facts Claude retains between conversations in a channel, is convenient, but nobody reviews it. Anything load-bearing, such as criteria, routing and lessons, therefore lives in git, and files always outrank channel memory.